**Review comments on a Claude Code configuration change**

*The proposal:* a team upgrading to Claude Code 2.1.307 wants to (a) enable `sandbox.allowNestedUserNamespaces` so that Chromium can run in sandboxed commands on its Linux machines, and (b) leave `allowedMcpServers` as it is, on the assumption that it still blocks an unwanted MCP (Model Context Protocol) server listed in `managed-mcp.json`.

**Comment on (a): right setting, but state the cost.** Claude Code 2.1.305 (October 20, 2026) added `sandbox.allowNestedUserNamespaces` so that sandboxed commands on Linux can create user namespaces, and Chromium and rootless podman are examples of programs that do so. The warning attached to the setting is that it lets those commands get around the sandbox's file protections. Please record in the change description that the team accepts this.

**Comment on (b): change requested.** The unwanted server uses stdio, and its only `${VAR}` references are in `env`. Version 2.1.305 changed `allowedMcpServers` to stop filtering exactly that kind of `managed-mcp.json` server, so this one will load on upgrade even though the allowlist omits it. Put it in `deniedMcpServers`.

**Suggestion: watch the new telemetry event.** Claude Code 2.1.307 (October 21, 2026) added an OpenTelemetry event named `claude_code.safety_event`. One is emitted for each tool call that was stopped, prompted or sent back by a permission rule, auto mode, a safety check, a hook or the sandbox. It will show when these controls intervene in a tool call after the rollout.